Fatima's Python agent signs in fine on new conversations. Whenever it picks up a conversation saved in her team's Postgres store, it fails with `Not logged in`. Her API key comes from an `apiKeyHelper` in her user `settings.json`.

The Python Claude Agent SDK explains the pattern. On a resume from a `SessionStore`, the adapter that mirrors transcripts to external storage, the SDK runs the subprocess with `CLAUDE_CONFIG_DIR` pointing at a temporary directory. Python fills that directory with credentials and `.claude.json` and nothing else, so the user `settings.json` and its helper never arrive.

Fatima can move `apiKeyHelper` into project settings or managed settings. Claude Code reads those files from locations that `CLAUDE_CONFIG_DIR` has no effect on, so the helper works on resumed runs. The TypeScript SDK differs: from Agent SDK v0.3.222 it also copies the user `settings.json`.